**Does one pending approval freeze the whole agent?**

I've been assuming approvals in Claude Managed Agents form a strict queue: everything stops, and call B can't start until I've answered call A. My session uses async tools.

**Answer:** Neither assumption holds there. In a Claude Managed Agents (beta) session with async tools, the agent can carry on with other work while a call waits for confirmation. Order isn't a gate either. If calls A and B both evaluated to `ask`, meaning they need your approval, and you send a `user.tool_confirmation` allowing B, then B can start while A is still waiting. If A must be settled before B begins, hold back your approval of B until you've dealt with A.